**Q: How does the Pitch Agent's pitch-deck skill want a list of categories with example companies written on a slide?**

As scannable bullet points. The skill's `formatting-standards.md`, in Anthropic's anthropics/financial-services repository, says to avoid unstructured text dumps. Its illustrative correct structure puts a bullet symbol before each category and indents the parenthetical examples on the line below:

```
✓  Consumer mobile and web language learning apps
   (Duolingo, Babbel, Memrise, Busuu)
✓  B2B enterprise language training platforms
   (goFLUENT, Speexx, Learnship)
✓  Online tutoring marketplaces
   (italki, Preply, Cambly)
```

The illustrative incorrect version, labeled a text dump, runs plain lines with no bullet symbols, such as `Online tutoring marketplaces (Preply, italki, Cambly)`.